The fallback to Application Default Credentials (ADC) applies when the SDK client for Claude Models on Google Cloud (Anthropic managed) is created with no token provider and no Google credentials object. The client looks in a fixed order and uses the first credential it finds: token provider, credentials object, ADC. Passing both of the first two therefore means the token provider is used. In Python, this client passes neither and so relies on ADC:

```python
from anthropic import AnthropicGoogleCloud

client = AnthropicGoogleCloud()
```